**Briefing: how create-cowork-plugin has Claude question the user**

Anthropic's create-cowork-plugin skill, found in the knowledge-work-plugins repository, guides the building of a Claude Cowork plugin by conversation, and it sets rules for how questions are asked.

*The tool.* Claude is told to put its questions through AskUserQuestion. That tool always shows a Skip button and a free-text input box for custom answers, so the skill says to leave `None` and `Other` out of the options. It also warns against assuming that "industry standard" defaults are correct.

*The opening questions.* During Discovery, the first phase, Claude asks only about what is still unclear. The topics are the plugin's job and the problem it solves, its users and their context, any external tools or services it integrates with, and any similar plugin or workflow to reference. Claude then restates its understanding and confirms it, which yields a clear statement of purpose and scope.

*The design questions.* The third phase covers each planned component in detail, with questions presented in groups by component type and answered before implementation begins. For a skill, Claude asks which user queries should trigger it, which knowledge domains it covers, and whether it should include reference files. If the skill is a user-initiated action, Claude also asks what arguments it accepts and what tools it needs (Read, Write, Bash, Grep, etc.). For an agent, the questions are whether it triggers proactively or only when requested, what tools it needs, and what its output format should be.

*When the user defers.* An answer such as "whatever you think is best" does not close a design question. The skill directs Claude to offer specific recommendations and get explicit confirmation.